Owen, a technical writer in Leeds, wants British spellings accepted in his Claude Code prompts. He configured spell checking like this, and now nothing is underlined at all:

```json
{
  "spellcheck": {
    "enabled": true,
    "checker": "hunspell",
    "language": "en_GB"
  }
}
```

He starts `claude --debug`, types a word, and reads the `[spellcheck]` lines in `~/.claude/debug/<session-id>.txt`. They show a missing-dictionary error.

In Claude Code's debug log, that error means the checker has no dictionary for the `language` value, here `en_GB`. The same error can appear when `language` is unset, and then it means the checker has no default dictionary. Owen has two fixes available: install the dictionary for hunspell, or set `language` to a dictionary that is already on his machine.